**Running an MCP tunnel behind a forward proxy with Docker Compose**

On a network with a forward proxy, two services of the Claude Enterprise MCP tunnel stack must learn its address: the tunnel client and the setup component. Extend the existing `environment` key of `tunnel-client`, and create a new `environment` key on `setup`. An install that removed `setup` in order to use its own server certificate edits only the client. The added line looks like `HTTPS_PROXY: http://proxy.example.corp:3128`.